Tomás manages the website of a regional theatre. He would like help reorganising his analytics setup, but he worries that an assistant might alter settings on its own and leave him with numbers that no longer match last season's.

The listing for Google Analytics by Markifact in the Claude marketplace speaks to this concern. It says the plugin manages key events, custom dimensions, audiences and property settings in Google Analytics 4 (GA4), and it adds: "Every change waits for your approval." By that account, whether the edit concerns a key event, a custom dimension, an audience or a setting of the property, it is held until Tomás approves it. This is the listing's description of Markifact's plugin, and it applies to every change, not just to certain kinds.